For a budget meeting, a developer at a car-rental company copies Anthropic's savings figures into a slide about the firm's damage-report assistant and labels them "expected savings."

The label overstates them. Anthropic's measured results for cost and intelligence levers on the Claude Platform are internal and directional, not guarantees. One example is the roughly 40% lower cost from running at `low` effort and re-running failures at `high`, compared with everything at `high`. Another is the 7% to 47% less time, for a few points of score, from showing an agent the elapsed time.

Results shift with the workload. Prompt caching saves less on shorter loops, and a newer model can raise or lower cost per task. The developer can use the published numbers to decide what to try, then measure each lever on real damage reports and present those results.